**Preconditions for enabling `file_upload`**

`file_upload` in the Claude API's browser use tool (`browser_toolset_20260801`) should stay disabled until the executor does two things. First, it resolves every path, following symlinks and `..` segments. Second, it accepts nothing that lands outside a dedicated, allowlisted upload directory containing only files meant for the task. The reason is that Claude writes the paths while reading untrusted pages. Without those checks, a malicious page could direct any file the executor can read to a site under that page's control.